**Review comments on a plan to port a Claude agent to Amazon Bedrock**

**"Keep `computer_20251124` for all models."** That holds for only some of them. Bedrock still accepts it for Claude Opus 5.5, Claude Sonnet 5.5, Claude Fable 5.2 and Claude Mythos 5.2, as a beta tool. Claude Opus 5.6 and Claude Sonnet 5.6 need `computer_toolset_20260801`. Do not fall back to `computer_20250124` with Claude Sonnet 5.5, Claude Fable 5.2 or Claude Mythos 5.2, since each rejects it everywhere.

**"Call tool search through Converse."** Please change this. The server tool is GA on Bedrock, but `bedrock-runtime` exposes it through InvokeModel only.

**"Add a destination for OpenTelemetry API spans."** Bedrock has no support for these. Destinations, added through the Admin API or the Console on the Claude API, are a beta limited to the Claude API and Claude Platform on AWS. Plan on SDK spans, which the SDKs emit in the application and which are in beta on Bedrock.

**"Run Managed Agents in our self-hosted sandbox."** Managed Agents has a Bedrock beta, with fewer features and a different SDK client, but self-hosted sandboxes are unsupported on Bedrock. Claude Platform on AWS has them in beta. A worker there cannot use Console environment keys and authenticates with IAM/SigV4 or an AWS-Console API key plus `AnthropicSelfHostedEnvironmentAccess`. If the agent moves there, note that self-hosted sessions cannot attach memory stores and that listing work with `GET /v1/environments/{id}/work` is unsupported, although the other work endpoints function.